**Giving the demo's health check access to CloudWatch metrics and SSM**

Two permissions, `cloudwatch:GetMetricStatistics` and `ssm:GetParameter`, have to be on the role that the long-horizon coding agent demo's session health check assumes, and the job has to assume that role rather than use the IAM user's credentials directly. Two lines added under `with:` in the `aws-actions/configure-aws-credentials@v4` step handle the role assumption:

```yaml
role-to-assume: ${{ secrets.AWS_AGENTCORE_ROLE_ARN }}
role-duration-seconds: 900
```

LEARNINGS.md in anthropics/riv2025-long-horizon-coding-agent-demo (archived, built for the AWS re:Invent 2025 demo) gives this change for the `check-session-health` job of `issue-poller.yml`.